**Test plan: write operations in a Plugins API integration**

This plan covers an integration that manages plugins for a Claude Enterprise organization, the only kind of organization where the Plugins API is available. The test key is an Enterprise Admin API key with both `read:plugins` and `write:plugins`, because the write scope grants no reads.

**Fixtures.** Plugins sit in marketplaces. A marketplace's owner is the organization or a single member, shown on the plugin as `owner.type` `organization` or `user`. Its source is `manual` (uploaded plugins) or one of `github`, `gitlab` and `public_git` (synchronized from a connected Git repository). Prepare one plugin for each owner and source pairing under test.

| Case | Fixture | Expected result |
| --- | --- | --- |
| Upload a version | `user` | `403` |
| Choose the served version (the one members receive) | `user` | `403`; only the owner can choose, in claude.ai |
| Read details, download files | `user` | Allowed |
| Delete | `user`, `manual` | Allowed |
| Upload a version | `organization`, `manual` | Allowed |
| Upload a version | `organization`, `github` | Refused |
| Delete | Any Git-synchronized plugin | Refused |

**Message check.** For the last two rows, the integration's error text should send the operator to the repository. The API blocks these changes because the next synchronization would reverse them.

**Identity check.** Place a plugin named `release-notes` in two different marketplaces. Names are unique only within a marketplace, so both can exist. The test fails if the integration stores plugins by name alone and one record overwrites the other. Storing by `id` avoids the collision.